To inspect every Bash call before it runs in a Python Claude Agent SDK application, write an async function with three positional parameters. The first, `input_data`, receives a HookInput dict containing `tool_name`, `tool_input` and `hook_event_name`. The second, `tool_use_id`, receives the intercepted tool call's ID as a string, or `None`. The third, `context`, receives a HookContext that is set aside for abort-signal support in the future. A function named `audit_bash` is then registered on `ClaudeAgentOptions` through a `HookMatcher`:

```python
hooks={
    "PreToolUse": [
        HookMatcher(matcher="Bash", hooks=[audit_bash]),
    ]
}
```